**Q: My chat history and the skills I uploaded disappeared from Claude in Word on my Windows PC in the fall of 2026. Did I delete them by accident?**

What you describe matches a problem that was reported for the Claude add-in for Microsoft Word. After the September and October 2026 Microsoft 365 updates on Windows, some users found that their chat history and their uploaded skills were missing from the add-in. The report tied the symptom to those two Windows updates and described it as affecting some users, not everyone. Anthropic was working with Microsoft to solve the issue at that time.